**Keeping restrictions enforced when adding real paths to Claude Code's sandbox**

Claude Code's Bash sandbox may not enforce a restriction if, for a symlinked home directory, you allow a real path such as `/data/you/work` and the restriction lacks a real path of its own. So any restriction that equals, encloses, or falls within an allowed path gets its real path added before the allowed paths are touched. A permission rule writes that path with a leading `//`, as `Read(//data/you/work/secrets/**)` does. The deny entries to go through, in every settings file, are `denyRead`, `denyWrite`, `credentials.files`, and the `Read` and `Edit` deny rules.